**Viewing skills from a terminal with an Anthropic API key**

With an API key stored in `ANTHROPIC_API_KEY`, one shell command retrieves the first page of skills directly from the Claude API host `api.anthropic.com`. The key is passed as a Bearer token in the `Authorization` header, next to the version header `anthropic-version: 2026-10-21`.

```bash
curl https://api.anthropic.com/v1/skills \
    -H 'anthropic-version: 2026-10-21' \
    -H "Authorization: Bearer $ANTHROPIC_API_KEY"
```

This command calls the List Skills endpoint, `GET /v1/skills`.